**Setting `egress.mode` and `egress.fqdnGke.hosts` together**

`egress.mode` and `egress.fqdnGke.hosts` together form a host allowlist in the `cma-sandboxes` Helm chart for self-hosted Claude Managed Agents (beta). They apply on Google Kubernetes Engine (GKE) with Dataplane V2. With the mode set to `fqdnGke`, sandboxes connect only to port 443 on the listed hosts. The mode carries no list of blocked ranges and accepts any address a listed name resolves to, so include only hosts whose DNS you trust.

```yaml
egress:
  mode: fqdnGke
  fqdnGke:
    hosts:
      - api.anthropic.com
```